**`.ruby-version` and `./scripts/bootstrap` in anthropic-sdk-ruby**

The anthropics/anthropic-sdk-ruby repository, home of the Anthropic SDK for Ruby, contains a `.ruby-version` file naming the Ruby version a contributor should install. According to CONTRIBUTING.md, the file should work with either of two version managers: rbenv, or asdf together with its ruby plugin. After following the chosen manager's instructions to install that version, the contributor runs the bootstrap script, which installs all the required dependencies:

```bash
$ ./scripts/bootstrap
```